**Is a missing `authorization_basis` a bug?**

*Q: My parser crashed on a Claude Code agent proxy credential event in the Compliance API feed because `authorization_basis` wasn't there. I assumed every event had it.*

It's optional and can also be null. All four credential activities in `GET /v1/compliance/activities` (`ccr_agent_proxy_credential_created`, `ccr_agent_proxy_credential_deleted`, `ccr_agent_proxy_credential_rotated` and `ccr_agent_proxy_credential_updated`) define `authorization_basis` as an optional object describing how the actor was authorized to make the change.

Some absences are expected. On `ccr_agent_proxy_credential_created`, it is absent for system-initiated operations and for credentials created via a provisioning link. On `ccr_agent_proxy_credential_rotated`, it is absent for automatic rotations initiated by the system rather than by a user. Have the parser accept both a missing field and a null on all four types.